A customer success team leaves notes on conversations in Zoom IQ. Their developer's app already displays those notes, and now teammates want to post, fix and remove notes from it as well.

The Zoom plugin for Claude (GitHub repository anthropics/knowledge-work-plugins) has a classic OAuth scopes reference that separates the two cases. The read scopes, `iq_comment:read` and `iq_comment:read:admin`, are associated only with Get conversation comments; this holds for the admin one even though its description says "Manage all comments information". The write scopes, `iq_comment:write` and `iq_comment:write:admin`, are associated with four APIs, each in a current and a [Deprecated] version:

- Get conversation comments
- Add new comments to the conversation
- Edit conversation comment
- Delete conversation's comment

Since a scope is the named permission tied to those APIs, the developer moves to a write scope, which also lists the call for reading comments.